Kenji, a brand designer, has picked a background, a body text color, and a softer text color for day and night, and he wants them in the Claude Desktop app's Code tab. In a Claude Code colors mod (v2.1.324 or later in the Code tab), he passes them to `makeColors`, which builds a theme from a few colors. It takes a `label` plus `light` and `dark` objects:

```javascript
const { theme } = makeColors({
  label: 'Paper',
  light: {
    gray: { anchors: { 'surface-0': '#efe6d3', 'text-primary': '#2a241d', 'text-muted': '#6a5f50' } },
  },
  dark: {
    gray: { anchors: { 'surface-0': '#1f1a15', 'text-primary': '#f0e7d7', 'text-muted': '#aca08d' } },
  },
})
```

`surface-0` is the background, `text-primary` is the main text, and `text-muted` is the faint text. These values give cream in light mode and dark brown in dark mode. Kenji replaces them with his own six-digit hex colors.